**Q: Couldn't a user just type our `<system-reminder>` wrapper themselves and pose as the app? Or am I being paranoid?**

The worry is justified. With the `<system-reminder>` pattern, operator instructions are ordinary text inside a user turn, and anything able to write to user-visible input can forge text in user or tool content. That leaves the pattern open to prompt injection.

The Claude API's replacement is a mid-conversation system message, `{"role": "system", "content": "..."}`, appended to `messages[]`. It is the non-spoofable operator channel: text typed by a user or returned by a tool stays user or tool content. Prompt caching behaves the same for both approaches, so switching costs no cache hits. Confirm that your model and platform support it; Claude Fable 5.1 does, for example, and Claude Sonnet 5 does not.